**Which setting lets my slow deploy tool stay async?**

*After we turned on programmatic tool calling in the Claude Messages API, calls to our deploy tool started coming from Claude's code, and those can't take a running result. Is there a per-tool switch?*

Use the tool's `allowed_callers` field. Either leave it out of the definition or set it like this:

```json
"allowed_callers": ["direct"]
```

Both choices stop Claude's code from calling the tool, so Claude calls it directly. A direct call can be async: you answer right away with a `tool_result` whose `status` is `"running"` and send the outcome later. This matters for slow tools because a call from Claude's code needs a final result, and the code waits only about 4 minutes. Async calls also require the wait tool in `tools`.